Sellers on a secondhand marketplace get listing descriptions written by Claude. To learn which policy lies behind a declined listing, the developer logged an explanation field on every response and found it empty almost every time.

The field is `stop_details` in the Claude Messages API response. When `stop_reason` is `refusal`, meaning Claude declined to respond, the `stop_details` object identifies the policy category that triggered it. For every other stop reason it is `null`, so the logging belongs inside the refusal branch, here in Python:

```python
if response.stop_reason == "refusal":
    print(response.stop_details)
```

One exception matters if the marketplace later enables Resumable Messages, which are in beta. On such requests every response has `stop_details`, and its `type` repeats `stop_reason`. A non-null `stop_details` then no longer signals a refusal, while the check on `stop_reason` keeps working.